Total response time drops significantly when independent lookups run concurrently, according to an illustrative scenario from Anthropic. In it, a research agent needs outside information on productivity tools and internal company metrics, and the first does not initially depend on the second. Claude, acting as the imagined agent, therefore runs a web search tool and a SQL database tool simultaneously, each connected through the Model Context Protocol (MCP). The capability at work is Claude's native parallel tool calling, shown in the single-agent example of the guide "Building Effective AI Agents."